**Q: I've been told the footer, logo and page number belong on the layout in pptxgenjs, not on each slide. Is that what Anthropic's pptx skill does?**

Yes. In the structured decks described by the pptx skill in anthropics/skills, footer text, the logo and `slideNumber` go on the layout and never on a slide. The skill defines one layout per slide frame with `defineSlideMaster()`: title, section divider, title only, chart + commentary, and table. Text regions on a layout are named placeholders, and each carries its position, size, weight and `color`. One detail is easy to miss. Chart, image and table placeholders need a `color` as well. Without it, prompt text and arrays of runs come out hard-coded as `000000`.